One shared enum seemed tidy to a developer at a comic-book subscription platform: the same list of words for what a reviewer said about a Claude security item and for how the item scored. Then a reviewer's negative verdict never matched the string `failed`.

Security posture, read through the Compliance API, keeps two vocabularies. An attestation is a person's recorded statement about a control, and its values are `completed`, `accepted_risk`, and `control_failed`. A result is the control's score, and its values are `passed`, `failed`, `not_attested`, and `descriptive`. The attestation shown as Failed is spelled `control_failed`, and it produces the result `failed`. Controls that are not rated are the exception, since they stay `descriptive` even when attested. The developer should define two separate enums and compare the endpoint's `rating` field only against the four result identifiers.